A Model Context Protocol server working on a slow request once had to keep its connection open until the result was ready, barring a disconnection from the client side. The Streamable HTTP transport specification gave it no permission to close the connection during computation, so connections could run for a long time. This limitation was the stated motivation for SEP-1699, "Support SSE polling via server-side disconnect", created on 2025-10-22. Requirements in force today come from the current MCP specification, not from that Final proposal.